The optional and mandatory location uses in Claude's consumer products, such as Claude Free, Pro and Max, work at different levels of detail. Optional use for product features like web search determines a city/region-level location from the IP address. Mandatory use for platform security and anti-abuse infers a country/region-level location from the IP address and other signals. Both levels are coarse-grained, and only the optional use can be disabled.